A team building a library catalog agent has its outbound link up, yet calls to the private catalog server still fail. The lead developer suspects that the certificate they issued is being refused, but doesn't know which log would confirm it.

With MCP tunnels on Claude Platform, a research preview feature, the place to look is the proxy's log. The proxy is the component that Anthropic reaches over inner TLS and that routes requests to the upstream MCP server. When Anthropic rejects the proxy's certificate during inner TLS, the proxy logs:

```
tls handshake failed
```

Inner TLS is the second of three layers where a request can fail, after the outbound connection to the tunnel edge and before routing and IP validation. On seeing this message, the team should check the server certificate's expiry, its Subject Alternative Name against `*.<tunnel-domain>`, and whether the signing CA is registered with Anthropic for this tunnel.